When Claude Code stops to ask whether Claude may move into a git worktree that sits outside `.claude/worktrees/`, it is checking a real change: entering that worktree relocates both the session's working directory and its write access. The tool behind the request is `EnterWorktree`. Claude uses it either to make a fresh, isolated worktree and move into it, or, by passing a `path` argument, to move into an existing worktree rather than creating another one.